**Someone told me Anthropic's on-call Claude usually finds the root cause in 4 minutes. Is that the typical figure?**

No, 4 minutes describes the fastest cases. According to Sachin Malhotra's article of August 18, 2026, the Claude Tag agent that serves Anthropic's Continuous Integration (CI) team posted its first evidence-grounded analysis a median of 14 minutes after an incident opened. In the fastest cases it named the root cause within 4 minutes in its first report. The two numbers also measure different things: the median concerns a first analysis grounded in evidence, while the 4-minute figure concerns naming the root cause. Malhotra noted that Claude doesn't always get it right the first time, and that human intuition and experience matter.